Marcus started a deployment in one terminal, forgot about it, and launched a second from another window. He wants his Claude Code plugin to refuse a second run while the first is active.

Workflow Locking solves this. The pattern comes from the advanced-workflows reference in the command-development skill of Anthropic's plugin-dev plugin (claude-plugins-official repository), and it prevents concurrent execution with a lock file. The start command, with `allowed-tools: Read, Write, Bash`, checks first:

```markdown
if [ -f .claude/deployment.lock ]; then
  ERROR: Deployment already in progress
  Started: [timestamp from lock file]

  Cannot start concurrent deployment.
  Wait for completion or run /deployment-abort

  Exit.
fi
```

If no lock exists, the command creates one and proceeds with the deployment. A separate completion command, with `allowed-tools: Write, Bash`, cleans up by running `rm .claude/deployment.lock`, which clears the way for Marcus's next deployment.